An infrastructure ticket at a catering-proposal builder reads: "Retire the old bot account or swap in a new one, whichever is quicker." That account happens to be the one that charges Claude usage to two hundred connected caterers.

The product uses Linked billing (beta on Claude Platform), and the bot is its operator service account, the only account that can bill linked customers. With customers already linked, both options have a cost, and the costs differ. Archiving the account stops all billing as the app. Changing the operator to another service account stops customers' OAuth tokens from billing.

Token refreshes break in both cases: `auth.claude.com`, Anthropic's authorization server, refuses every refresh of a working token with `unauthorized_client` after a change or an archive.